**How many tools does the Common Room connector for Claude expose, and are there any for objects and segments?**

The connector's Claude marketplace listing shows 14 tools, and every name begins with the prefix `commonroom_`. Three of them have "object" in the name: `commonroom_list_objects`, `commonroom_create_object` and `commonroom_update_object`. Two have "segment" in the name: `commonroom_create_segment` and `commonroom_update_segment`. The list also includes `commonroom_get_catalog` and `commonroom_submit_feedback`. Together these seven make up half of the 14:

```
commonroom_get_catalog
commonroom_list_objects
commonroom_create_object
commonroom_update_object
commonroom_create_segment
commonroom_update_segment
commonroom_submit_feedback
```